**Identifying the kind of rate limiter on a Claude API workspace**

Workspace rate limits in the Claude API come in several kinds, and each kind of limiter has a string value that identifies it. Four such values are shown here, and they are not the full list:

```
"fast_itpmca"
"fast_otpm"
"input_tokens_per_minute"
"input_tokens_per_minute_cache_aware"
```

All of them belong to the type that the Claude API reference describes as the rate limiter type and names `WorkspaceRateLimitType`.